**Questions and answers: `input_examples` on Claude API tools**

*What is the field?*
`input_examples` is an array of sample inputs in a tool definition. Claude reads the samples to see how the tool should be called.

*Can I attach examples to any tool?*
No. They work on two categories: tools that you define yourself and Anthropic-defined client tools. They do not work on server tools, on the computer use toolset or on the browser use toolset.

*Will the API tell me when an example contradicts the schema?*
Usually it will, by returning a 400. The check is not guaranteed, so validating each example against `input_schema` is your job. Consider this user-defined tool:

```json
{
  "name": "get_order",
  "description": "Call this when the user asks about an order",
  "input_schema": {
    "type": "object",
    "properties": {"order_id": {"type": "string", "pattern": "^ORD-[0-9]+$"}},
    "required": ["order_id"]
  },
  "input_examples": [{"order_id": "12345"}]
}
```

The sample `12345` lacks the `ORD-` prefix, so it violates the schema. Because the schema uses `pattern`, the API may not check it, and the request could pass with a faulty example inside. A corrected sample is `{"order_id": "ORD-12345"}`.

*Does it take a beta flag, as the MCP connector does?*
It does not. The MCP connector, which lets Claude call tools on a remote MCP server, is a beta feature that needs a flag such as `mcp-client-2025-11-20` on `client.beta.messages.create(...)`. `input_examples` is a plain field on a regular `tools` entry and works without a beta header or beta namespace.